**When somebody at Anthropic actually looks at our prompts, which reason codes describe that, and how do they differ?**

Two of the four Access Transparency reason codes refer to viewing. Access Transparency is the record of human access by Anthropic personnel that eligible customers read through the Compliance API Activity Feed, and the code appears in each event's `reason_code` field.

`safety_review` tells you the content was viewed in the course of a usage-policy or safety investigation. `incident_response` tells you it was viewed while Anthropic was investigating an incident affecting your organization. The remaining codes, `policy_violation_investigation` and `csae_report`, describe content being preserved.